To cut database chatter, someone on a chess-coaching app's team changed a polling value from its default to `2s`. Now students watching the coach's analysis see some updates arrive up to two seconds late.

The app runs several self-hosted Claude Managed Agents servers on PostgreSQL, and the changed value was `store.event_poll_interval` (`CMA_STORE__EVENT_POLL_INTERVAL`). It sets how often each server asks the database for the latest events in the sessions that its clients are streaming. When one server records an event and the student's stream comes from another, the event waits at most about that interval before reaching the stream.

Restoring the default brings the wait back to roughly 25 milliseconds at most:

```yaml
store:
  event_poll_interval: 25ms
```

The servers need a restart to apply the edit. The setting matters only with `store.backend: postgres`.